Seeing the **Risk detection** page on a self-hosted Claude Managed Agents server doesn't prove that checks of agent sessions will work. The feature runs with four inference providers: Microsoft Foundry, Claude Models on Google Cloud (Google managed), Amazon Bedrock, and the Claude API. One configuration displays the page while each check fails right away, and that's `inference.provider` with the value `gateway`.